A developer maintains a PHP storefront for a furniture retailer and wants Claude to draft product blurbs. The company already has AWS access keys, including temporary ones with a session token, and the developer would rather not write request signing by hand.

Anthropic's PHP SDK has a client for Amazon Bedrock's `bedrock-runtime` endpoint. `Bedrock\Client::withCredentials` takes the access key ID, secret key, region and session token as named arguments. The request then goes through `$client->messages->create`, here with Claude Opus 4.6:

```php
<?php

use Anthropic\Bedrock;

$client = Bedrock\Client::withCredentials(
    accessKeyId: getenv('AWS_ACCESS_KEY_ID'),
    secretAccessKey: getenv('AWS_SECRET_ACCESS_KEY'),
    region: 'us-west-2',
    securityToken: getenv('AWS_SESSION_TOKEN'),
);

$message = $client->messages->create(
    maxTokens: 256,
    messages: [
        ['role' => 'user', 'content' => 'Describe an oak side table.']
    ],
    model: 'global.anthropic.claude-opus-4-6-v1',
);
echo $message->content[0]->text;
```

Models numbered 4.6 or lower don't support API version `2026-10-21` on Bedrock, so this code needs the last major SDK version before it.